To analyze a creative practice, a learner can look at what the work is for and what makes it specific, and also at what it costs to make and how technology acts on those costs. The Value Lens and the Production Lens address these, respectively. Both are taught before the 4D Framework is introduced in Claude Academy's course AI Fluency for Creative Work.